**Which actions wipe Claude Tag transcripts?**

*Our Slack admins and our Claude admins are different people. What should each avoid doing if we must retain Claude Tag session transcripts?*

Three actions delete them: removing a channel, deleting the channel in Slack, and disconnecting a Slack workspace. After any of the three, the Claude Compliance API cannot return those transcripts.

Asking both groups to be careful is a weaker safeguard than exporting. Claude Tag transcripts have no default retention period and go away with their channel or workspace, so an organization that must retain them should copy them to its own archive as they are ingested. With that export running, the copy exists before anyone changes a channel or a workspace connection.